**Wipe the history or shrink it?**

Jonas has just finished debugging a login redirect in Claude Code, and his next job is a database migration. He knows that long sessions get heavy, but he is never sure whether to erase the conversation or merely shorten it.

The rule of thumb is to run `/clear`, which removes the chat history, when starting a new task, and `/compact`, which summarizes it, when continuing a long one. A simple test settles unclear cases: if the next prompt would make perfect sense in a brand-new session, clear before sending it.

The migration request passes that test. Every previous message is resent on every turn, so keeping the login discussion means paying for it again with each migration prompt. Because `/clear` cannot be undone, Jonas first copies out anything he may still want.